**Q: How do I verify that Google Cloud's Agent Platform reviews Auto mode actions for our Claude Desktop on 3P deployment before the February 16, 2027 cutoff?**

Test every model your users can select before Claude Code's built-in safety check ends. Follow the "Test Auto mode checks on one device" procedure, beginning at the step **Start a Code session in Auto mode**, then read the diagnostic report. A pass means the report has a `verdict` line and no `no_verdict` line.

Skip any instruction about the **Server-side Auto mode checks** setting, because it has no effect with this provider. Where the test's results table says to check a gateway, check the proxy you set with a base URL key, if you use one.